With his configuration for a chess-coaching agent finished, a developer opens a terminal and hesitates over where credentials go and which command comes first. His provider block takes its organization from `var.organization_id`, a string variable.

A first run of the Anthropic Terraform provider, currently in beta, goes in this order:

```bash
ant auth login
export TF_VAR_organization_id="00000000-0000-0000-0000-000000000000"

terraform init
terraform plan
terraform apply
```

`ant auth login` signs him in through the `ant` CLI and saves the login in a profile, meaning a named configuration file, which the provider then uses. The zeros are a placeholder for his real organization ID, shown by `ant auth status`. `terraform init` installs the provider, `terraform plan` previews the changes, and `terraform apply` makes them. One caution: an exported `ANTHROPIC_API_KEY` or `ANTHROPIC_AUTH_TOKEN` overrides the login and should be removed with `unset`.